Part of the plugin that lets Claude ring or message a user's phone runs on that user's own computer. Among the items the Claude marketplace lists as included in the /call Me plugin, alongside call-me and four hooks, the entry marked as running locally is named Callme, written as one word with a capital C.